Lena, Extuitive's plugin in the Claude marketplace for Facebook and Instagram advertising, lists five tools for creating Meta objects, one for each of campaigns, ad sets, ads, ad creatives and custom audiences:

```
create_meta_campaign
create_meta_adset
create_meta_ads
create_meta_adcreatives
create_meta_custom_audience
```

Alongside them is `estimate_meta_reach`, which corresponds to the reach estimation that the listing includes among the plugin's build-and-launch features.